**Prompts and tools in Community Funding NZ compared**

All Too Human's Community Funding NZ plugin, which connects an AI to a database of New Zealand community grant funders, offers both built-in prompts and tools. A prompt guides the user through a common job, whereas a tool is something that the AI calls.

**Prompts.** There are three. One finds funders for a project, one prepares an application by working through the funder's own questions, and one drafts the application in the funder's language.

**Tools.** There are eight:

- `search_funders`
- `get_funder`
- `list_filters`
- `rounds_opening_soon`
- `rounds_closing_soon`
- `report_outcome`
- `suggest_funder`
- `flag_funder_detail`

A user does not have to start from a prompt in order to reach the tools. Asking in plain English also works, and the AI then calls the tools that the request needs.

The names of the last three tools in the list match the plugin's three feedback jobs, in which information travels from the user back to All Too Human:

| Feedback job | Matching tool name |
|---|---|
| Report how an application went | `report_outcome` |
| Suggest a funder that the database is missing | `suggest_funder` |
| Flag a detail that is wrong | `flag_funder_detail` |

Feedback does not alter the database directly. A person reviews everything that users submit before it changes anything.